An organization's default design system in Claude is already selected when a teammate starts a deck or a design. One exception applies: it doesn't replace a design system that the person has already picked on the same device. To work without any design system in a conversation, clear every checkbox, and the chip under the message box reads No design system. If Claude ignored the design system, look at that chip and select one in + > Design system. Design systems are in beta on Pro, Max, Ultra, Team and Enterprise plans.